**Porting a raw-schema Claude request between PHP, Rust and Ruby**

Moving a structured outputs request, one that sends Claude a raw JSON schema to follow, from PHP or Rust to Ruby adds one key. In the Claude PHP SDK and Rust SDK, a dedicated format type is built from nothing but the schema. Ruby uses a plain hash for the format, and that hash states its kind explicitly with `type: "json_schema"`. Each example assumes a variable holding the schema.

```php
JSONOutputFormat::with(schema: $schema)
```

```rust
JsonOutputFormat::new(schema)
```

```ruby
format: { type: "json_schema", schema: schema }
```